A two-person studio runs a text adventure game on the Claude API. A request keeps failing with an error about a `thinking` block, the part of a response that holds Claude's reasoning, and neither developer can find the cause. Their draft note to support says only that saved games sometimes break.

A support request about a thinking error should include two things. One is the `request-id` header of the response that failed. The other is the error message in its entirety, without paraphrase or trimming. These messages can open with a position in the request, as in this pattern:

```text
messages.{i}.content.{j}: Invalid `signature` in `thinking` block
```

The studio updates its logging to record the `request-id` header and the complete message for each failure, then pastes both into the note.